**Web search gave me citations automatically. I added web fetch and Claude's answers have none. What changed?**

The two tools differ on this point. Citations are always on for web search, whereas the Claude API's web fetch tool treats them as optional and leaves them off unless you ask. Turn them on in the tool definition, and Claude is able to cite specific passages from the documents it fetches:

```python
client = anthropic.Anthropic()

response = client.messages.create(
    model="claude-opus-5-6",
    max_tokens=4096,
    messages=[
        {
            "role": "user",
            "content": "Please analyze the content at https://example.com/article",
        }
    ],
    tools=[
        {
            "type": "web_fetch_20250910",
            "name": "web_fetch",
            "citations": {"enabled": True},
        }
    ],
)
```

That example uses the Python SDK; in raw JSON the setting is `"citations": {"enabled": true}`.